**What vaults remove and what they add in Claude Managed Agents**

Vaults in Claude Managed Agents are per-user containers of credentials, and using them takes two jobs off your application. You don't run your own secret store, and you don't pass tokens on every request. They also give you attribution: the audit trail is tied to the vault, so you always know which end user an agent was acting for.